**`request_id` on tool-message `assistant_response` events**

`request_id` is the server-assigned API request ID on Claude Code's OpenTelemetry events. On a `claude_code.assistant_response` event that has a `tool_use_id`, which records a message Claude sent to the user with a tool (Claude Code v2.1.332 or later), it is the ID of the API response that held the tool call. When that response also has text, the text-reply event and the tool-message event share one `request_id`.